`stop_reason: "tool_use"` can appear on a Claude API response that includes a web search call. It is returned in place of `pause_turn` when Claude calls the web search tool and one of your client tools (tools whose results your application supplies) in the same group of parallel tool calls. At that point the search has not run. Return the client tool results, and the API performs the search in that next request.